**I want to share a Claude Data dashboard with a coworker who has no access to our warehouse. I figured she'd need her own access before she could see any results. Is that right?**

Not if live sharing is turned on. Live sharing is a Claude Data feature that lets people in your organization who open a dashboard you've shared see results from your connections, even if they don't have access to the data source behind the dashboard. Its scope is limited: live sharing covers just the queries that the dashboard needs. It is on by default on Team plans and off by default on Enterprise plans, so check which state applies to your organization.